**Two token sources in the browser use tool**

The browser use tool (`browser_toolset_20260801`) follows standard tool use pricing on the Claude API. Tokens accrue first from declaring the toolset, an overhead added to each request, and second from whatever your executor (the code that runs Claude's browser calls) sends back. Screenshot and zoom images in those tool results are billed as image input. Text results add tokens as well, including accessibility trees, page text, and console or network entries.